An independent real estate agent, Sofia, spends her evenings answering buyers and passing listings along to her partner. She wonders whether Claude, linked to her Gmail, can only read her mail or can also help produce and send it.

The Gmail connector for Claude includes five tools, or named operations, for writing and sending mail. `create_draft` and `list_drafts` deal with drafts: making one and listing those that exist. `reply` answers a message, `forward` passes a message on, and `send_message` sends one. So the connector covers outgoing mail as well as incoming. Drafting replies is also the first ability in the Claude marketplace listing's summary line, "Draft replies, summarize threads, & search your inbox." For Sofia, `reply` and `create_draft` match her buyer responses, and `forward` matches the listings she sends her partner.